**What Cowork needs to use a member's Chrome**

Two things must be in place before Claude can browse in a member's own Chrome from Cowork, in a Team or Enterprise organization that shows **Chat** and **Cowork** separately. The member must have the extension installed, and an owner must enable the capability. Owners look for **Browser access** under **Organization settings > Capabilities**; when no such entry appears, the settings menu item to choose carries the feature's own name, **Claude in Chrome**.